**If I configure a session resource with credentials in Managed Agents, will those credentials show up again in the resource config?**

Not if they are write-only. `BetaManagedAgentsSessionResourceConfig`, the type for a configured session resource in Claude's beta Deployments API, echoes the input minus write-only credentials. What you supplied is reflected back, with those credentials left out.

A configured resource can be a GitHub repository, a file or a memory store, and the union has a member for each:

```
BetaManagedAgentsSessionResourceConfig =
  BetaManagedAgentsGitHubRepositoryResourceConfig
  or BetaManagedAgentsFileResourceConfig
  or BetaManagedAgentsMemoryStoreResourceConfig
```

When comparing the echoed config with your original input, expect any write-only credentials to be missing.